**Q: Does one real-time location scope cover both users and IP phones on the Zoom Phone Dashboard? I figured it would.**

It doesn't, because users and IP phones are listed under separate scopes. The partner-built Zoom plugin for Claude (anthropics/knowledge-work-plugins) has a granular OAuth scopes reference that assigns `phone:read:realtime_location_users` to "List real time location for users" and `phone:read:realtime_location_devices` to "List real time location for IP phones". The IP phone scope says `devices` rather than phones. A third Dashboard endpoint, "List tracked locations", uses `phone:read:list_tracked_locations`. All three are listed with an `:admin` or a `:master` suffix, as in `phone:read:realtime_location_devices:admin`.